Yardi Matrix, a real estate market intelligence plugin for Claude, can search properties in three ways according to its Claude marketplace listing: by location, by owner or by risk profile. The same listing says that the plugin can also pull two kinds of figures, rent trends and occupancy metrics. These are among the capabilities the listing describes for analysts, investors and asset managers.